A `_wo_version` argument is the trigger that makes the Anthropic Terraform provider (beta) send a new write-only value to the API. Write-only values are sent but never stored in state or plans, and every write-only argument has one of these companions. On an `anthropic_beta_vault_credential`, `token_wo` pairs with `token_wo_version`. To rotate the secret, supply the new value and change the companion as well. The new value alone doesn't suffice, since Terraform can't detect a change to a write-only value and the API never returns secrets.